**I assumed the Claude for commerce shopping agent forgets everything when the chat closes and can't help after the sale. Right?**

Neither assumption holds. On memory, the shopping agent in the open-source Claude for commerce blueprint keeps what a customer asks it to remember and applies it in later sessions. A shopper who says "remember my shoe size" can have that used on a future visit. On after-sale help, it answers questions about orders, delivery, returns, and policies. Those answers come from your own order and policy systems, which the agent reaches through the backend interface that you implement.